**Do long-term Amazon Bedrock API keys ever expire?**

*I made a long-term key to try Claude in Amazon Bedrock. Will it time out by itself, and is it fine to ship with it?*

That depends on whether the key has an expiration date. A long-term bearer token, which AWS calls a long-term Amazon Bedrock API key, stays valid until its expiration date. One that has no such date never expires, so don't count on it lapsing automatically.

The token belongs to an IAM user and carries that user's permissions. As for shipping, AWS recommends long-term tokens only for exploration. Trying Claude on the `bedrock-mantle` endpoint fits that purpose. For long-lived access, the recommended path is a Bedrock service role with AWS-managed keys.